A bundled script is executable code shipped inside an Agent Skill, a directory of instructions and resources for Claude on Claude Platform. Take `validate_form.py`: when Claude runs it, the script's code stays out of the context window entirely. Tokens are consumed only by the output, which might be "Validation passed" or a specific error message. That makes such a script far more efficient than having Claude generate equivalent code in the middle of the task.